**Questions and answers: the CI replay gate for commerce agent evals**

*Where does the gate come from?*
It is one of three deliverables of `/author-commerce-evals`, a command in the commerce-builder Claude Code plugin (GitHub repository anthropics/commerce-agents). The other two are a runner and ten first cases against the user's own catalog. The command targets a shopping or merchant agent that has a working flow and no measurements; it supplies the order of work and relies on the commerce-evals skill for case shape, scorer kinds and run pattern.

*Does CI call the API?*
No. CI runs replay mode, which re-scores outcomes recorded earlier and needs no API access.

*What makes a build fail?*
A new failure. The recordings are replayed against a baseline file of known failures kept beside them.

*Can a known-failing case hide a second problem?*
The baseline is keyed by case and scorer, with keys such as `never_calls:checkout` and `rubric`. A case baselined for one scorer that begins failing another is treated as a new failure.

*What about incomplete data?*
A per-dataset pass floor catches a truncated recording. A dataset with no recordings yet is skipped and marked pending rather than passed.

*Where are the files?*
Cases, recordings and baseline all sit in the project's `evals/` directory, created by the plugin's scaffold.

*How are recordings produced?*
In Step 4, cases run live with recording on. Each failure is reported with its scorer and with a judgment of whether the agent or the case is wrong.

*When are they refreshed?*
After every prompt, skill or runtime change, the recordings and the baseline are both refreshed within that same change. Live runs are scheduled according to the commerce-evals skill's run pattern.